**Q: I'm tired of approving sign-ins. If I set a Claude saved login to "Always allow," what am I agreeing to?**

You're letting Claude sign in to that site and act on your behalf there without confirming with you first. The permission covers that one site only. Storage differs from the default "Ask every time" mode too: the password is encrypted with a key Anthropic holds instead of being locked with your passkey, so Claude can keep using the login even if you lose the passkey.

Use "Always allow" only on sites where you're comfortable with that much autonomy. Claude may still ask for approval in some situations. Saved logins are in beta, rolling out gradually on Pro, Max, and Ultra plans in the US.